`forceLoginOrgUUID` in a computer's managed settings stops Claude Code from starting any session that has `ANTHROPIC_API_KEY`, `ANTHROPIC_AUTH_TOKEN`, or `apiKeyHelper`. Developers need to remove these, and administrators need to remove `apiKeyHelper` from managed settings if it's set there. A gateway on the Enterprise Admin Console's **Connection** page doesn't need those keys. Where developers still need one, skip `forceLoginOrgUUID` and use this key, which requires Claude Code 2.1.336 or later:

```json
{
  "allowedAdminConsoleOrgUUIDs": ["xxxxxxxx-xxxx-xxxx-xxxx-xxxxxxxxxxxx"]
}
```